**`file://` and custom eval pages**

`file://` is enough to open a custom eval or hillclimb page, the kind of extra HTML view written beside the report builder's `report.html` in the `claude-api` skill's eval tooling. That works because the page loads nothing from the network: no scripts from a CDN, no remote fonts and no remote images. As a result, the eval data shown on the page stays on the machine.